**I tried to open the Claude Science desktop app and it won't let me in. Did it get discontinued?**

Yes, the standalone Claude Science desktop app has closed. Access to it ended on December 16, 2026, and on January 8, 2027 for Enterprise. Claude Science itself still exists: it has moved out of its own desktop app and into Claude. You no longer install a separate program. Instead, you turn Claude Science on inside Claude, at claude.ai/science. On Team and Enterprise plans, an Owner has to turn it on for the organization first. If you used the old app, claude.ai/move-claude-science is where you add that work to Claude, although a Team or Enterprise admin may need to allow the move first.